`ANTHROPIC_FOUNDRY_BASE_URL` is an environment variable that gives the Anthropic SDK's Microsoft Foundry client a full base URL, such as `https://example-resource.services.ai.azure.com/anthropic/`. It is an alternative to `ANTHROPIC_FOUNDRY_RESOURCE`, which holds the resource name, in every SDK except C#. For API key authentication the client needs one of those two values together with the key, which it reads from `ANTHROPIC_FOUNDRY_API_KEY`. The client picks these variables up automatically when they are defined.